**Hooks around an MCP server's request for input**

In the middle of a tool call, an MCP server may ask the person using Claude Code for input. Two moments in that exchange can trigger hooks, the user-defined handlers Claude Code runs at lifecycle points. The window after the person has answered but before the server receives the answer is `ElicitationResult`. The earlier moment, when the server makes its request, is `Elicitation`.